The pairing agent for a chess club finishes its round assignments, yet the volunteer's script goes on waiting for more events. She did write `break` in the case that detects the finish.

That `break` only leaves the `switch`. The Claude Managed Agents TypeScript event loop puts `switch (event.type)` inside `for await`, so it gives the loop a label and exits with `break loop;`. The exit fires on a `session.status_idle` event whose stop reason isn't `requires_action`, the value meaning the session still needs something from the client:

```typescript
const stream = await client.beta.sessions.events.stream(session.id);

loop: for await (const event of stream) {
  switch (event.type) {
    case "session.status_idle":
      if (event.stop_reason.type !== "requires_action") break loop;
      break;
    case "session.status_terminated":
      break loop;
  }
}
```

The plain `break` after the `if` ends just that case, and streaming continues.